**Attaching workspaces to a federation rule in Go**

A federation rule's workspaces are addressed at /v1/organizations/federation_rules/{federation_rule_id}/workspaces. Posting there adds a workspace and returns an `*anthropic.BetaFederationRuleWorkspace`, and a GET there returns a `*pagination.PageCursor[anthropic.BetaFederationRuleWorkspace]`. In the Anthropic Go SDK the POST is called `Add` and uses `anthropic.BetaOrganizationFederationRuleWorkspaceAddParams`, while the GET is called `List` and uses `anthropic.BetaOrganizationFederationRuleWorkspaceListParams`. Pass the rule's ID as the string argument to either beta method on `client.Beta.Organization.Federation.Rules.Workspaces`.

```go
ws, err := client.Beta.Organization.Federation.Rules.Workspaces.Add(ctx, federationRuleID, addParams)
page, err := client.Beta.Organization.Federation.Rules.Workspaces.List(ctx, federationRuleID, listParams)
```